The manager of an amateur choir has a concert coming up at a hall in an unfamiliar city. A hotel somewhere in town is not good enough for him, because the singers need to sleep close to the hall itself. He wonders whether an AI assistant can search by a place that specific.

The trivago MCP server, offered through the Trivago listing in the Claude marketplace, accepts that kind of location. It lets users search for hotels and other accommodations by two things, travel dates and location. The location can be as broad as a country or a city, or as narrow as a specific venue, a landmark or another point of interest. The choir manager can therefore provide the concert dates and name the hall as the location instead of settling for the whole city.